**Q: I'm building a Claude Code plugin and I also share deep links with teammates. Did version 2.1.91 bring anything useful for either?**

It brought one change for each. Claude Code 2.1.91 let plugins ship executables under a `bin/` directory and invoke them as bare commands from the Bash tool, that is, by the command name alone.

For deep links, the release added support for multi-line prompts in links of the form `claude-cli://open?q=`, where the prompt follows `q=`. A newline is encoded as `%0A`, and such encoded newlines are no longer rejected. For example, this link carries a two-line prompt:

```
claude-cli://open?q=first%0Asecond
```